Elena is auditing a Kubernetes cluster before it hosts the proxy for her company's Claude Code sessions. She has checked application service accounts and wonders what else could see the proxy's keys.

A pod for the self-hosted Agent Proxy (public beta) requires that nothing else reads its secrets. Apart from the cluster's own controllers and administrators, no workload or account in any cluster, and no identity that one can obtain, may:

* read the Agent Proxy key or the proxy's Secrets
* obtain the cloud identity of the proxy or its node
* run on its node
* reach its disk

Add-ons belong in her audit too. One such as a network plugin can have access to Secrets in all namespaces by default. If Elena can't confirm this condition, and also that nothing else can change the proxy, she uses a VM and keeps the key out of that cluster.